**Spinning up extra agents just to review output feels wasteful. The Claude Fable 5 agent that did the work already has all the context, so isn't it the best reviewer on a long run?**

Usually not. On long Claude Fable 5 runs, separate verifier subagents with a fresh context tend to outperform self-critique. A verifier subagent is a second agent whose job is to check the work, and it starts without the working agent's accumulated history.

This is a tendency and not a guarantee, but it is the recommended setup for long-running tasks. State it explicitly in the prompt: tell Claude Fable 5 to establish a way of checking its work at a set interval, and to run that check with subagents against the specification.